**`CLAUDE_CODE_RESUME_` variables in the VS Code chat panel**

Environment variables whose names start with `CLAUDE_CODE_RESUME_` have no effect in the chat panel of the Claude Code VS Code extension. This holds for both ways of supplying them: setting them in VS Code's environment, or listing them in the extension's `environmentVariables` setting. For making Claude wait for you after a reload, the extension has a separate setting, `continueAfterReload`, which you uncheck.